A freight planning assistant starts two slow jobs, a route calculation and a warehouse stock sync. The route comes back first. Claude describes it to the dispatcher and makes no further call, although the sync is unfinished. The developer wonders whether something broke.

Nothing is wrong. With async tools on the Claude Messages API, a slow call is answered at once with a `tool_result` whose `status` is `"running"`, and the outcome is sent later. Claude can end its turn while such a call is running, for example to report on one call while another runs, or to answer the user. That response has a `stop_reason` of `end_turn` and no tool call. It is a normal part of the conversation and does not end the work. The application sends the sync's result in a new `user` message when it is ready.